**We index slide decks, and some slides are just a diagram with no words. What can actually go in the `content` array when I send them to Claude as search results?**

Only text. A `search_result` block in the Claude API is text-only, and each item in its `content` array must have this form:

```json
{"type": "text", "text": "Slide 4: Navigate to Settings > Configuration."}
```

The `type` value has to be `"text"`, and `text` has to be a non-empty string. Images and other media are not supported inside the array, so the diagram itself can't be included there. A wordless slide fails on the second rule as well: if your extractor yields `""` for it, that isn't a valid text block, so leave it out of the array.